A media company's internal dashboard sets per-employee spending caps in Claude Enterprise. Its author built the admin calls with only an authentication header, while the company's Messages API client also sends a version header. A reviewer asks whether the difference is intended.

The admin calls should carry the version header too. On September 1, 2026, the `anthropic-version` header was added to the guides for the Claude Enterprise endpoints of the Admin API (user management and spend limits), the Claude Enterprise Analytics API, and the Compliance API. It belongs on every request to these endpoints, as in the rest of the Claude API.

The dashboard's author can set `anthropic-version` once in the shared request builder, so that spend-limit calls and any later user-management or analytics calls all include it.